A research technician has been asked to combine a 10x dataset and a Smart-seq2 dataset by the end of the week. She has never done a cross-technology integration and wants an outline of the work before she writes any code.

The basic sysVI workflow in the scvi-tools skill of Anthropic's bio-research plugin has four steps. sysVI stands for System Variational Inference, and a "system" is a technology, study or lab.

1. Prepare the data: label each dataset with its system, concatenate, and store raw counts.
2. Select highly variable genes (HVGs), taking the system into account.
3. Set up and train the model.
4. Extract representations: take the latent representation, then cluster and visualize.

All steps run in Python after these prerequisites:

```python
import scvi
import scanpy as sc
import numpy as np

print(f"scvi-tools version: {scvi.__version__}")
```

The printed version matters because sysVI may be accessed differently depending on it.